# Two Slack structures that fit the Claude Tag model imperfectly

The Claude Tag API (beta, Claude Enterprise organizations only) models Slack as workspaces and channels. An object is *set up* once Claude Tag holds a settings record for it. Enterprise Grids and group direct messages each bend this model, in opposite directions.

## The Grid has no object

An Enterprise Grid gathers one company's workspaces, but the API gives it neither a resource nor an ID. Its effect is on ownership: an active Grid connection makes your organization the owner of every Grid workspace that no other organization has connected. Ownership alone doesn't make such a workspace visible. Before setup, three requests return `404`: filtering List Slack Workspaces by its Slack ID, listing its channels, and looking up one of its channels that isn't set up. Setting up a channel there is still permitted and sets up the workspace with no settings, after which it is an ordinary workspace.

## The group direct message borrows a channel's object

A group direct message carries a Slack ID shaped like a channel's. Claude's use in one sets it up, giving it an ID, a place in lists and readable values. No field identifies it, though a rejected change's error message does.

Most writes are refused. A `400` answers a setup request for one that isn't set up, settings sent in a setup request or update, a Claude Tag Bundle attachment, and a removal. Two requests succeed: a setup request with no settings object for one already set up returns `200`, like a read, and a Bundle that a person attached can be detached.

The removal `400` has no `error_code`. It shares that form with channels holding certain owner-managed settings, such as a restricted runner pool, which an owner removes in claude.ai. Both cases apply to every organization, whether Claude is on or off.